When an edit to the system prompt, the tools or the fixed parameters fails in the middle of a Claude tool runner loop, one possible cause is the runner's default behavior. Where threads are available, this beta SDK helper runs on a message thread, and those three things aren't editable there. A developer who needs this restriction removed should create the runner without a thread.